Funding the tests does not clear costlier speedups for testing. A user can approve a measuring budget for a Claude API latency comparison and still see the paid levers (changes that raise cost) only priced and described as not tried, apart from pairings that could stay within the limit. Measuring them takes a separate decision: the user accepts speed at any price or names a cost limit per task, which the measured search needs once paid levers are in the plan.